`starting_at` is the required query parameter of `GET /v1/organizations/analytics/usage_report`, the legacy Claude Enterprise token usage endpoint in the Claude API. It marks the start of the date range and is inclusive. The value is a timezone-aware RFC 3339 date-time. Two limits apply: it must be no earlier than 2026-01-01T00:00:00Z, and on the first page of results it must fall on a UTC day no more than 456 days before the current UTC day.

```http
GET /v1/organizations/analytics/usage_report?starting_at=2026-03-01T00:00:00Z
```